A mobile app's API has been slow since Tuesday, and the engineer who maintains it wants to examine three kinds of evidence with Claude's help: recorded messages, request paths and numeric measurements. She needs to know whether one add-on covers all of them.

The Coralogix plugin for Claude has tools named for each. For logs, traces and schemas, its marketplace listing shows `get_logs_v1`, `get_traces_v1` and `get_schemas_v1`. For metrics it shows three more, all beginning with the prefix `metrics__` (two underscores): `metrics__list_v1`, `metrics__metric_details_v1` and `metrics__range_query_v1`. These six tools match the listing's statement that the plugin enables Claude to work with a team's logs, metrics and traces and to run queries. The engineer describes the slowdown in natural language, which is how the listing says users explore and debug issues in their Coralogix data.